# Design note: storing before-and-after state from Claude Code activities

**Goal.** An internal history view shows each Claude Code change as a "before" column and an "after" column, filled from the Claude Compliance API feed at `GET /v1/compliance/activities`. Three activity types supply such pairs, each with its own rule for a missing side.

| Activity type | Before | After |
|---|---|---|
| `claude_code_team_memory_updated` | `previous_checksum` | `new_checksum` |
| `claude_code_team_onboarding_guide_updated` | `previous_checksum` | `new_checksum` |
| `claude_code_team_memory_acl_updated` | `previous_access_level` | `access_level` |

**Team memory content.** The checksums describe the organization's shared team memory on either side of the update, and `previous_checksum` is null when that memory did not exist. The view also stores `version`, the store's version number after the change. All three fields are optional.

**Onboarding guides.** Here the checksums cover the guide's content, and either side can be null. A guide that did not exist has a null `previous_checksum`, while a deleted guide has a null `new_checksum`.

**Team-memory access.** The ACL activity records that an RBAC (role-based access control) group was added to or removed from the team-memory access list. Rows are keyed on the required `group_id`, the group's tagged ID. The required `action` is `"set"`, `"removed"` or `"unspecified"`, and `"set"` covers both an addition and an update. `access_level` is the level granted when the action is `set`. `previous_access_level` is what the group had beforehand, is absent for a group that wasn't previously listed, and for removals holds the level that was removed.

**Decision.** Both columns are nullable for every type, and the view keeps `action` wherever the record provides it.